**Do I have to abandon the tool runner and write a manual loop just to throw away one bad Claude reply?**

No. The Claude SDK tool runner (beta) lets you take over its message history for an iteration. By default it appends the assistant message and any tool results after each tool-call turn. Taking over replaces that behavior, and it suits three needs: discarding a response so the turn is sent again, injecting a follow-up message, and building the tool result yourself.

You take over by modifying the runner's messages from inside the loop body. The method depends on the SDK: Python has `append_messages()`, while TypeScript has `setMessagesParams()` and `pushMessages()`. For that iteration the runner appends nothing, so keeping the conversation valid becomes your responsibility.